# Moving work AI use onto the account an organization governs

One goal of an AI use policy is to move AI use off personal accounts and onto the organization's account. Claude Team and Enterprise plans both give administrators controls for this, through email domains and through Claude Code sign-in.

The first control stops new personal accounts on the work domain, and it takes two actions. The organization verifies its email domain, and it turns on the setting called Restrict organization creation. From then on, a work address can't be used to create a new personal Claude account. Staff join the organization's account instead, by invitation, by invite link, or by organization discovery, the prompt to join that people on the domain see at signup.

Verification involves someone outside the usual admin role: whoever manages the website domain adds a single DNS record. The domain may take as long as two days to show as verified. That delay is no reason to hold the rollout, since invitations and the policy announcement can go out today and the domain work can follow when IT is ready.

A separate list, the allowed domains, decides who may come in. It holds the email domains permitted to join the organization. When a staff member's address is on another domain, that domain has to be added in Organization settings before the person can be brought in.

Developers need their own attention. Where staff use Claude Code, they should sign in to it with the organization's account, which extends the policy from chat to development work. IT can restrict Claude Code logins to the organization using Claude Code managed settings.